`view="full"` and `memory_versions.retrieve` are the two routes to historical text in a Claude Managed Agents memory store (public beta), where each change leaves an immutable snapshot called a memory version. The first adds `content` to the items of `memory_versions.list`, whose default is metadata only. The second fetches a single version by ID. Both in the Python SDK:

```python
versions = client.beta.memory_stores.memory_versions.list(store.id, view="full")

version = client.beta.memory_stores.memory_versions.retrieve(
    version_id, memory_store_id=store.id
)
print(version.content)
```